A teammate's checklist for a museum audio-guide app says to fill in a connection type, a target, and a profile ID on the Claude authorization link. The developer only wants visitors to log in and has no idea what values to supply.

None are needed. An authorization request for signing in with Claude (in beta) should leave out these three parameters, because sign-in doesn't use them:

```
connection_type
connection_auth_target
user_profile_id
```

This applies whether the parameters travel in the query string of a standard request or in the body of a pushed authorization request. Omitting `connection_type` also affects what visitors see. A request with only sign-in scopes, such as `openid email`, and no `connection_type` doesn't need an organization, so the approval page doesn't ask the visitor to select one.